**Briefing in questions: unanticipated problems in `FDA-Clinical-Protocol-Template.md`**

*What is this file?*
It is an asset of the clinical-trial-protocol skill in Anthropic's anthropics/healthcare GitHub repository. It gives a suggested protocol format for NIH-funded Phase 2 and 3 trials run under an Investigational New Drug (IND) or Investigational Device Exemption (IDE) application.

*Where do unanticipated problems appear?*
They are covered in 8.4. That heading follows 8.3.6 on serious adverse event reporting, 8.3.7 Reporting Events to Participants, 8.3.8 Events of Special Interest and 8.3.9 Reporting of Pregnancy.

*What makes an event "unexpected"?*
The example text gives the definition of the Office for Human Research Protections (OHRP), which looks at nature, severity or frequency. These are weighed against the characteristics of the participant population being studied and against the research procedures in protocol-related documents, such as the informed consent document and the research protocol approved by the Institutional Review Board.

*Must causation be certain?*
No. The definition accepts events that are "possibly related" to participation, meaning there is "a reasonable possibility that the incident, experience, or outcome may have been caused by the procedures involved in the research."

*Does only physical harm count?*
No. Psychological, economic and social harm are included alongside physical harm.

*What might a study change in response?*
The template lists five examples that might need to be considered. Inclusion or exclusion criteria can be modified to mitigate newly identified risks, and safety monitoring procedures can be added. New enrollment can be suspended or study procedures halted for enrolled participants. Informed consent documents can be modified to describe newly recognized risks, and previously enrolled participants can receive additional information about those risks.